Informal decisions made over email or in Slack fall outside the privacy policy drift check in Anthropic's privacy-legal plugin. Neither channel is read. The check draws on structured outputs that the team has saved to the configured folder, so a decision that exists only in a message thread will not show up in a sweep. This boundary is listed among the stated limits of the `policy-monitor` skill in the claude-for-legal repository.